Letting an MCP server send messages into a Claude Code session became possible with release 2.1.80 of Anthropic's terminal coding tool. The changelog describes the feature as a way to "allow MCP servers to push messages into your session" and labeled it a research preview when it was introduced. The flag that provides this is `--channels`.